Amir's team already runs several tool servers for inventory lookups, built on an open standard, and he has been writing Go adapter code by hand to use those tools with Claude. His network colleague also asks whether the client library can work with tunnels to those servers.

The standard is MCP, the Model Context Protocol, and the Anthropic Go SDK (anthropic-sdk-go) added two related pieces. MCP tool helpers came in version 1.41.0, released on 2026-05-06, and are what Amir should evaluate in place of his adapters. Support for MCP Tunnels came in version 1.58.0, released on 2026-07-16.

Version 1.41.0 suffices for the helpers alone, while tunnels need 1.58.0 or later. Version 1.77.0 (2026-09-30) still described MCP tunnels as beta when it added a read-only `transport` object to Tunnel.